**Q: My parser treats `allowed_inference_geos` in Claude's workspace creation activity as an array and keeps failing. What's the real format, and how does it differ from the default geo field?**

It is a string. In the `platform_workspace_created` activity from the Compliance API (`GET /v1/compliance/activities`), `allowed_inference_geos` gives the inference geos that the workspace allows as a comma-separated list in one string, such as "global,us". When every geo is allowed, the value is "unrestricted".

```json
{
  "type": "platform_workspace_created",
  "workspace_id": "wrkspc_01HX...",
  "allowed_inference_geos": "global,us"
}
```

Check for "unrestricted" first, and split on commas otherwise. The other field, `default_inference_geo`, is the inference geo the workspace uses when a request does not specify one. Both fields are optional and may be null.